`ThinkingConfigAdaptive` configures adaptive extended thinking for a Claude API request in the Rust SDK (the `anthropic` crate, in beta). It goes to the `thinking` setter of `MessageCreateParams`, and its `display` setter takes a `ThinkingDisplayMode`. With `ThinkingDisplayMode::Summarized`, the thinking output comes back summarized. Both types live in `anthropic::types::messages`. Models differ in the thinking settings they accept, so confirm that the target model supports this configuration.

```rust
use anthropic::types::messages::{
    MessageCreateParams, MessageParam, ThinkingConfigAdaptive, ThinkingDisplayMode,
};

let params = MessageCreateParams::new(
    "claude-opus-5-6",
    [MessageParam::user("Why does this recursion never terminate?")],
    16000,
)
.thinking(ThinkingConfigAdaptive::new().display(ThinkingDisplayMode::Summarized));
```